**Q: I've registered an OpenTelemetry destination with the beta Claude API. What can I do with it afterwards: check on it, edit it, remove it?**

All three work on the destination's own path in the beta Claude API, and the HTTP method decides the action:

```
GET    /v1/organizations/telemetry_destinations/{destination_id}
POST   /v1/organizations/telemetry_destinations/{destination_id}
DELETE /v1/organizations/telemetry_destinations/{destination_id}
```

`GET` (Retrieve a Telemetry Destination) reads the destination's configuration, its state and its most recent delivery results. `POST` (Update a Telemetry Destination) changes the destination's settings, its state or which workspaces it covers. `DELETE` (Delete a Telemetry Destination) deletes the destination together with its workspace list.